**Q: Before I dig into code, can someone give me the big picture? I want to estimate the mix of cell types in each Visium spot with DestVI, and I'd like to know the order of operations.**

DestVI is the scvi-tools method for deconvolution, which estimates cell type proportions per spot from a single-cell reference. The scvi-tools skill in Anthropic's bio-research plugin lays the workflow out in six steps:

1. Load the spatial data, such as Visium output.
2. Load the single-cell reference, which needs raw counts and cell type annotations.
3. Prepare the data by subsetting both datasets to their common genes.
4. Train the reference model, CondSCVI (conditional scVI), on the single-cell data.
5. Train DestVI on the spatial data, starting from the trained CondSCVI model.
6. Get the cell type proportions for each spot.